`computer_20251124` is the earlier computer use tool on Claude Platform. Claude Opus 5 accepts it when the request carries the tool's beta header. Claude Fable 5.2 and Claude Mythos 5.2 respond to it with a 400 error on every platform except Amazon Bedrock. Its replacement for these two models is the computer use toolset, `computer_toolset_20260801`. Migrating takes two steps: declare `computer_toolset_20260801` in place of the old tool, and update the agent loop so that it works with the toolset.